Lindiwe handed her duties as an administrator of the parent organization to a colleague when she changed teams. Her replacement, Sam, wants to confirm that her role was really taken away and to see which role she held, so that he can ask for the same one.

The Claude Compliance API logs this in its activity feed as `parent_organization_member_removed`, which records that a parent-organization admin role was removed from a user. Three fields describe the removal. `parent_organization_id` is the parent organization whose admin roster changed, `user_id` is the user who lost the role, and `role` is the role that the user held at the time of removal.

```
GET /v1/compliance/activities?activity_types[]=parent_organization_member_removed
```

Sam looks through the results for the event whose `user_id` matches Lindiwe's account, then reads `role` from it.